**Why registering needs no beta argument but attaching does**

Registering a bucket with an Anthropic SDK involves no beta value in the code, which can suggest that none is ever needed for Enterprise Frontier Safeguards (EFS, in beta) customer-owned storage. The SDK is in fact sending `anthropic-beta: efs-2026-10-01` automatically, and it does so on External Storage requests such as registration. Attaching the bucket to a workspace, or detaching it, is a workspace request that the automatic header doesn't cover. Supply `efs-2026-10-01` yourself on any such Admin API workspace request that sets `inference_data_privacy`.